The seccomp filter in Anthropic Sandbox Runtime (srt) blocks the creation of Unix domain sockets on Linux, and it has a documented limitation. It does not prevent operations on Unix socket file descriptors that a process inherits from a parent process, or on ones passed to it via `SCM_RIGHTS`. The srt README states that for most sandboxing scenarios, blocking socket creation is sufficient to prevent unauthorized inter-process communication (IPC).